**Text legibility in images for Claude vision**

Text legibility is part of the image quality guidance for Claude vision: when the words in a picture matter, they should be readable and not too small. Two processing steps can erode them. One is the downscaling applied to an image that exceeds the model's resolution limits, and the other is heavy JPEG compression. Pre-resizing, cropping, or doing both is worth considering before the request. A crop made solely to enlarge the lettering should not remove key visual context.